Server evaluation of tool calls can be scoped to an entire toolset, a single tool, or a custom tool in Claude Managed Agents (beta). For the broad scope, edit `default_config` on `agent_toolset_20260401` or an `mcp_toolset`; for one tool, add a `configs` entry; for a custom tool, edit its definition. The value in all three is `"permission_policy": {"type": "auto"}`. The API leaves it opt-in, though on Amazon Bedrock agent and MCP toolsets sent with no policy receive `auto` (or `always_ask` where it is unavailable).

```json
{
  "type": "mcp_toolset",
  "mcp_server_name": "github",
  "default_config": {"permission_policy": {"type": "auto"}}
}
```